Fable and Mythos models each have three IDs supported by the browser and computer toolsets, which are beta classes in Anthropic's Python and TypeScript SDKs:

- Fable: `claude-fable-5-2`, `claude-fable-5-1`, `claude-fable-5`
- Mythos: `claude-mythos-5-2`, `claude-mythos-5-1`, `claude-mythos-5`

Any of the six can be the model for an agent that works in a web browser or on a desktop through these toolsets.